Four of the seven skills in plugin-dev, Anthropic's toolkit for developing Claude Code plugins, are plugin-settings, command-development, agent-development and skill-development. The plugin-settings skill covers configuration patterns using `.claude/plugin-name.local.md` files. The command-development skill deals with creating slash commands with frontmatter and arguments. In agent-development the subject is creating autonomous agents with AI-assisted generation, and skill-development explains creating skills with progressive disclosure and strong triggers.